Marisol, a data analyst, asks Claude Code to look through a very large exported log file. On her older installation the attempt ended in an error because the file was too big to read whole, so she took to cutting files into pieces by hand before each request.

Claude Code 2.1.145, released May 19, 2026, changed how the Read tool handled this case. When a whole-file read exceeded the token limit, the tool returned a truncated first page carrying a "PARTIAL view" notice, where it had previously failed with a hard error.

Marisol can run `claude --version` and update if her installation predates 2.1.145. The token limit itself still applies: a read marked "PARTIAL view" holds only the first page of the file, and she should not treat that result as covering the file's full contents.